**Starting Claude Code background processes through a required launcher**

When an organization requires Claude Code processes to start through its own launcher, the background supervisor, its workers, and other background processes need that launcher put in front of them by configuration. There are two equivalent ways. One is the environment variable `CLAUDE_CODE_PROCESS_WRAPPER`, which has to be delivered through `~/.claude/settings.json` or managed settings; exporting it in a shell is the wrong route. The other is the `processWrapper` setting. If the two are both present, the environment variable's value is the one used.